**Finding the organization behind a Claude API key**

A developer who holds a Claude API key and wants information about the organization associated with it can authenticate with that key and send `GET /v1/organizations/me`. The response gives information about that organization. Anthropic's Claude API reference lists this request under the name Get Current Organization.